A data journalist is building a research tool that displays Claude's answer piece by piece. She needs to tell fragments of prose apart from fragments of JSON input and from citations, and to know which field holds the payload.

The Claude API's beta Messages API labels these content block deltas with a `type` value. Three members of the `BetaRawContentBlockDelta` union cover her needs:

```
BetaTextDelta        type: "text_delta"        text: string
BetaInputJSONDelta   type: "input_json_delta"  partial_json: string
BetaCitationsDelta   type: "citations_delta"   citation
```

She reads `type` first. For `"text_delta"` the words are in the `text` string. For `"input_json_delta"` the fragment is in `partial_json`, which is also a string. For `"citations_delta"` she reads the singular `citation` field, whose possible types include `BetaCitationCharLocation`, `BetaCitationPageLocation` and `BetaCitationContentBlockLocation`.